Responding to a regulator, filing something, clearing a launch, sending a demand, terminating someone and signing a contract all have legal consequences, so a non-lawyer is told to expect a pause ahead of them. The pause brings a question about whether an attorney has reviewed the matter, plus a short brief meant to speed up that discussion. Users who are not lawyers learn about this checkpoint while setting up the regulatory-legal plugin from anthropics/claude-for-legal, through its cold-start-interview skill.